**My understanding is that the Allium connector for Claude can only read Explorer queries, with nothing for creating or removing them. Correct?**

No, the connector's tool list includes create and delete tools as well. Explorer queries are how Allium's Claude marketplace listing says results get saved, and five tools deal with them: `create_explorer_query`, `get_explorer_query`, `list_explorer_queries`, `run_explorer_query`, and `delete_explorer_query`. A second set of three covers Explorer visuals: `create_explorer_visual`, `get_explorer_visual`, and `delete_explorer_visual`. Queries and visuals therefore each have a create, a get, and a delete tool, while the list and run tools in this group are for queries.